# Retrospective: why a first Claude Tag access report undercounted channels

A platform team built a report of which Slack channels had which Claude Tag Bundles, the named sets of access such as connectors and repositories. It used the Claude Tag API, a beta API available only to Claude Enterprise organizations. The first draft had four defects.

**It looked for a per-channel Bundle list.** The plan assumed that each channel could be asked for its Bundles. No such endpoint exists for channels or workspaces. The rewrite called List Bundles, listed every Bundle's targets (its attachments), and joined those targets back to channels.

**It passed the wrong workspace identifier.** The channel inventory starts with List Slack Workspaces and continues with List Slack Channels for each workspace, both with `include_inherited` set to `true`. The draft sent the `slws_` ID to the second call. That call takes Slack's own workspace ID, found in `slack.workspace_id`, which looks like `T01ABCD2EFG`. The draft also stopped after the first page, although every page of each list has to be read.

**It treated a workspace target as a single row.** A target of type `slack_workspace` extends to the channels in that workspace. The corrected join expands an `slws_` ID into the workspace plus all of its channels, while an `slch_` ID resolves to one channel.

**It stopped when the API calls finished.** The lists leave out some access and some channels, so a check in claude.ai follows them. Only after that check does the final step happen: flagging whatever policy forbids, such as Claude being on in an unapproved channel or a guest policy of `allow`.